**Q: I assumed the MCP Core Maintainers vote on a SEP right there in the review meeting and it's settled that day. Is that right?**

No. The formal review meeting is where a SEP, a Model Context Protocol proposal, gets presented, and the vote runs on after it. The presenter can be the author, the working group lead, or the sponsoring Core Maintainer. That person covers the proposal itself, the questions that remain, and any implementation feedback.

Once the presentation is over, the SEP's sponsor opens the acceptance vote. It remains open for 7 calendar days, and its close marks the end of the three-week formal review that began when the agenda was published.